**Q: Any ground rules for using Claude on emails, memos and similar writing?**

Claude Academy's AI Fluency for Scientists course (beta) gives three rules for writing with AI.

1. You are accountable. Because your name is on the message, every claim in it is yours to defend.
2. Read everything before you send it. This covers text that Claude drafted, and also text that Claude only shortened or rephrased.
3. Work in pieces and in rounds. Begin with the structure, then work on each piece, then on the whole thing, and give feedback every time.